**In what order do the Mac preparation steps go?**

I'm new to this and want an overview before I type anything. The goal is memory stores (beta on the Claude API) with a self-hosted Claude Managed Agents worker on macOS.

**Answer:** There are four steps, which need administrator rights and come before you start the worker:

1. Create `/System/Volumes/Data/mnt/memory` and make the worker's user its owner.
2. Add an `mnt` line to `/etc/synthetic.conf`, once only. Stop if a different line starting with `mnt` is already there.
3. Run `apfs.util` with the `-t` option, which creates the `/mnt` link without a restart.
4. Check the result with `ls -ld /mnt /mnt/memory`.

Anthropic has tested this setup on macOS 26.7.1 with the `ant` CLI worker.